**Starting a cloud session from the Claude Code CLI: how is the environment chosen if I never picked one?**

Claude Code works through this order for cloud sessions started from the terminal, such as with `claude --cloud`:

1. The environment you picked with `/remote-env`.
2. With no pick, the Anthropic-hosted environment, when your list has one.
3. Otherwise, the first environment in your list that isn't a bridge environment.

A bridge environment is an entry that Remote Control registers to represent your own machine. It isn't a cloud environment, so the fallback passes over it. To control the outcome, make a pick with `/remote-env`. For a self-hosted environment, `--environment` with its `ccpool_` ID overrides both the pick and the fallback for one invocation, on Claude Code v2.1.224 or later.